**Where are the limit settings? Bounding runs and consultations**

Developers who want to rein in a multiagent session often search the `multiagent` block for numeric caps. In Claude Managed Agents (beta, header `managed-agents-2026-04-01`), several of these controls live elsewhere. What follows concerns the `multiagent_20261001` type and advisor models, neither of which Amazon Bedrock provides.

*The length and shape of a workflow run.* A run is a background program, written by the agent, that coordinates many agents. You can guide its duration through the agent's instructions, with a sentence such as "Give the run a one-hour time limit." The division of labor is steered the same way. An instruction can assign one agent per contract, have a second agent review every contract (those where the first agent found nothing included), and send anything that fails review to be redone and reviewed again.

*The number and size of advisor consultations.* An advisor is a model that the primary thread consults mid-turn. The Managed Agents `advisor` setting differs from the advisor server tool on the Messages API: it has no `max_uses`, `max_tokens` or `caching` field, and advice comes as thread events instead of `advisor_tool_result` blocks. The model compatibility table and the plaintext versus redacted result variants are shared between the two.

*A consultation already in progress.* Send a `user.interrupt`, and pick its target with care. With the advisor thread's `session_thread_id` (Java `sessionThreadId`, PHP `sessionThreadID`, C# and Go `SessionThreadID`), it abandons that one consultation. Sent at session level, it terminates the advisor thread and no advice is delivered. An interrupted or failed consultation doesn't fail the agent's turn, and the agent proceeds after a generic failure notice.

*Total spend.* A session budget, set when the session is created, covers both runs and consultations. Its amount is in cents, so "500" means $5.